A social media manager at a restaurant group asks a colleague whether the link between Claude and their animation tool has anything for uploading media, exporting finished work or handling a team's library. The colleague checks the tool names.

The Jitter connector's listing in the Claude marketplace shows five tools in those areas. Jitter is a motion design platform, and the connector brings Claude into a user's Jitter files.

- Media: `create_media_upload` and `complete_media_upload`.
- Export: `get_export_url`.
- Team libraries: `listTeamLibraryTokens` and `manageTeamLibrary`.

The answer to the manager is that each of the three areas has at least one tool. The listing also says that everything Claude creates is a fully editable Jitter file, which the user opens in Jitter to refine, preview and export. Using the connector requires a Jitter account.